An engineer who has shipped Slack bots moves to a browser chat and asks what proves who sent a request. Slack and WhatsApp sign every webhook, but a browser request proves nothing.

In Anthropic's Chat SDK × Claude Managed Agents quickstart (`managed-agents/chat-sdk` in `anthropics/claude-quickstarts`), identity comes from the `getUser` function in `src/bot.ts`. It is the security boundary for every route that exposes a conversation:

- The Chat SDK web adapter calls `getUser` on each `/api/chat` POST.
- `src/app.ts` runs the same check, via `authenticate`, before `/api/activity`, `/api/sessions` and `/api/history`.

When `getUser` returns `null`, the result is a 401 everywhere. One function thus decides who may send messages, watch the live activity feed, list sessions and replay transcripts.